Different users of Claude Desktop on 3P can receive different settings from a server that answers over HTTPS with a JSON config overlay for each user. Whatever values the response contains take precedence over the local settings, and they turn read-only. The app has supported this since version 1.10628.0. The endpoint's address goes, as a string, into `bootstrapUrl`, which an administrator sets in an MDM profile or the local configuration file and nowhere else.